**We call Claude Opus 5.6 from one PHP service and one Go service. Which fields should our monitoring read to count safety blocks?**

Read `stop_reason` first. A response that a safety classifier stopped comes back from Claude Opus 5.6 as a normal API response, and the marker is `stop_reason: "refusal"`. Count the responses that carry that value.

To break the count down by cause, read the category. In the API response it is `stop_details.category`. The PHP SDK spells it `stopDetails.category`, as Java does, and the Go SDK spells it `StopDetails.Category`, as C# does.

Some refusals have no category at all, so your dashboard needs a bucket for uncategorized ones. A counter keyed only on the category would miss those refusals, while one keyed on `stop_reason` catches them.